**Boxing in a third-party server without breaking the connection**

Tomás found a community Model Context Protocol (MCP) server that searches his game project's source files. He wants it walled off from the rest of his workstation, but he assumes a wall would cut its link to his MCP client.

The baseline for third-party local MCP servers, and the default when unsure, is a container, for example with Docker or Podman. Tomás mounts nothing beyond what the server needs, which here is the project directory it is meant to work on.

The link survives. His server uses the stdio transport, in which the client spawns the server as a subprocess and the two exchange messages over stdin and stdout. That transport works unchanged with a container, because the client talks to the container's stdin and stdout exactly as it would to a bare process.